Records about Claude Code managed settings in the Claude Compliance API feed (`GET /v1/compliance/activities`) refer to profiles and groups by tagged ID, and the prefix shows which kind of object is meant. User groups, such as those in the `ranked` array of `org_claude_code_managed_settings_assignments_updated`, have IDs of the form `rbac_group_...`. Settings profiles, including the ones named in profile creation and deletion records, have IDs of the form `cmsp_...`.